`anthropic.NewClient` in the Anthropic Go SDK (`github.com/anthropics/anthropic-sdk-go/v2`) accepts `option.WithFederationTokenProvider` to authenticate a SPIFFE workload through Workload Identity Federation. That option takes a token provider of type `func(ctx context.Context) (string, error)` first and an `option.FederationOptions` struct second. Here `fetchJWTSVID` is the provider, returning the workload's JWT-SVID (its signed identity token), and four environment variables fill the struct:

```go
client := anthropic.NewClient(
	option.WithFederationTokenProvider(fetchJWTSVID, option.FederationOptions{
		FederationRuleID: os.Getenv("ANTHROPIC_FEDERATION_RULE_ID"),
		OrganizationID:   os.Getenv("ANTHROPIC_ORGANIZATION_ID"),
		ServiceAccountID: os.Getenv("ANTHROPIC_SERVICE_ACCOUNT_ID"),
		WorkspaceID:      os.Getenv("ANTHROPIC_WORKSPACE_ID"),
	}),
)
```